**Q: Our team is split across several AI coding agents. I assumed the skill that scaffolds MCP Apps was Claude Code only. Is there an install command that isn't tied to one tool?**

The skill isn't limited to Claude Code. The Vercel Skills CLI installs skills across different AI coding agents, and it can install the MCP Apps skill with one command:

```bash
npx skills add modelcontextprotocol/ext-apps
```

The skill is called `create-mcp-app`. It is a folder of instructions and resources that an agent with Skills support loads when relevant, in this case to generate an MCP App, an interactive UI application for the Model Context Protocol. Each teammate can confirm the installation by asking their agent "What skills do you have access to?" and looking for `create-mcp-app` in the reply.